**`upstream.allowed_ips` and `upstream.disable_ip_validation`**

`upstream.allowed_ips` is a proxy configuration field in MCP tunnels on Claude Platform (research preview). It lists the IPv4 CIDR ranges or single addresses that the proxy is allowed to connect to, and its default is the RFC1918 private ranges. A second field, `upstream.disable_ip_validation`, defaults to `false` and turns off upstream IP validation entirely when enabled. The two fields are mutually exclusive, so a configuration uses one or the other.